A holding company's procurement lead learned that two of its businesses would each sign their own agreement with Anthropic for Claude Enterprise, and she asked IT what that meant for setup. It meant splitting along contract lines. When business units need separate contracts with Anthropic, the company runs one Claude Enterprise organization (the boundary around members, groups, settings, and data) per separate contract. Each organization is treated as its own rollout, so the five rollout decisions are repeated for every one. The test is the contract itself. A third business in the group only wanted its own cost center on the shared bill, and that alone is not a reason to create another organization.